Lucía's accepted proposal for the Model Context Protocol (MCP) needs about two more weeks of work, and the cutoff is tomorrow. She is drafting a message asking to push the whole release back, afraid that otherwise she starts over from zero.

MCP's release date does not move for unfinished proposals, so the request would not help. The cutoff is soft freeze, 2.5 months before release, and a SEP (a proposal reviewed by the Core Maintainers) that misses it is considered for later releases.

She does not lose her progress. An accepted SEP keeps its status unless a substantial redesign requires another review. A proposal still awaiting a decision also keeps its status and goes back to the SEP review queue. A place in the later release is not promised, though: inclusion depends on how ready the proposal is and on that cycle's scope.